Automatic retries in the Claude SDK do not get past an HTTP 429 that comes from reaching the usage tier's monthly spend cap, the most an organization can spend on the Claude API in a calendar month. Usage is paused at that point, so each retry fails until access resumes. Access returns at 00:00 UTC on the first day of the next month, or earlier if the organization obtains a higher limit, for example by moving to a higher tier.